The procedure-coding skill in Anthropic's anthropics/healthcare GitHub repository assigns CPT and HCPCS Level II procedure codes from encounter documentation. It handles CPT Category II tracking codes, which are four digits followed by F and written ####F, under the same rule it applies to quality-reporting G-codes (the G8-/G9- range). Category II codes are reported when the encounter is part of a quality-reporting workflow. They are not reported whenever the underlying data point happens to appear in routine vitals or in the patient's history.